Procurement at a freight-forwarding company has asked that an existing customs-paperwork assistant be moved onto Amazon Bedrock's `bedrock-runtime` endpoint, home of the `InvokeModel` and `Converse` APIs. The engineer reviewing the prototype finds that it leans on a managed agent, packaged skills, a built-in link to outside tool servers, and tools invoked from code.

Each of those dependencies blocks a straight move. On `bedrock-runtime`, Claude Managed Agents is not supported, and neither is the agent infrastructure made up of Agent Skills, the MCP connector and programmatic tool calling. The endpoint does support the Messages API and tool use, so a version for it must be built from those. Claude Platform on AWS is an Anthropic-operated alternative with AWS Marketplace billing and typically same-day feature access. The Availability section on each feature's page shows where that feature works.